An agent edits a Python eval runner for a Claude app, starts it, and gets a refusal. That outcome is intended under the Claude API skill: the sha taken over `_state.json.harness_paths` and the runner file no longer matches the approved value. The right step is to hand the decision to the human user, whose re-approval alone unblocks the run, just as only the user passes `--approve-harness` to `runner-scaffold.mjs`. The check responsible is the harness-integrity gate, which runners in other languages must keep.